**Can Anthropic swap the transparency log's signing key overnight? Our in-house checker hardcodes the fingerprints.**

A planned rotation comes with notice. For the Access Transparency transparency log (beta), Anthropic announces the rotation and its switch date in the published key fingerprints at least 30 days ahead.

What you do next depends on how your verifier trusts keys. Since yours pins the published fingerprints, it needs both the new fingerprint and its switch date loaded before that date arrives. A verifier built the other way, holding the key set locally, fetches the set again when it encounters a signature whose key hash it doesn't have. Users of Anthropic's `axt-verify` upgrade on the switch date to the release carrying the new key.